**Since `resources.add()` takes the session ID first in Python, I wrote `resources.delete(session.id, resource.id)` to match. Correct for Claude Managed Agents?**

The order differs for deletes. In the Python SDK, the resource ID is the positional argument and the session goes in as a keyword:

```python
client.beta.sessions.resources.delete(resource.id, session_id=session.id)
```

Here `resource.id` is the ID returned when the file was added to the session or listed. Underneath, this beta call in Claude Managed Agents is `DELETE /v1/sessions/{session_id}/resources/{resource_id}`. TypeScript and Ruby use the same method name as Python, `client.beta.sessions.resources.delete()`. Go and C# write `client.Beta.Sessions.Resources.Delete()`, Java and Rust write `client.beta().sessions().resources().delete()`, and PHP writes `$client->beta->sessions->resources->delete()`.